Adding a Model Context Protocol (MCP) server to Claude Code under a name that's already taken at that scope (the registration level, such as local or user) fails with a "server already exists" error. You can either choose a fresh name or clear the old entry with `claude mcp remove <name>`. The same name can exist at several scopes, and removal then needs to be told which copy you mean, so it answers `exists in multiple scopes`. The option that selects the copy is `--scope`, as in `claude mcp remove claude-code-docs --scope local`.